Every Monday, an office administrator at a dental practice is asked which roles are open and who has applied. The answers sit in the practice's Breezy Hire account, and he wonders whether Claude could reach that information directly so that he doesn't have to copy it into a chat by hand.

The Breezy MCP server, offered on the Claude marketplace as the Breezy HR MCP plugin, makes that connection. It links Claude directly to a user's own Breezy Hire instance, meaning the account that holds that organization's hiring records. Through the link, the user can view two kinds of data, position data and candidate data, and can also interact with them. For the administrator, this means the open roles and the applicants are both within reach of the conversation. Tools such as `get_position` and `get_candidate` are among those the plugin provides.